Taking over a colleague's project, an engineer finds an eval for a board-game rules assistant that runs on Claude. It was created with `/claude-api build-eval`, and the engineer wants to know which measurements beyond answer quality the colleague chose to track, without digging through old chat history.

The place to look is `perf_fields` in `_state.json`. During the grading step of `/claude-api build-eval`, the user is offered a menu of side-channel metrics that the runner can log on every case: output length, tool-call count, whether the model refused, whether it hit `max_tokens`, format adherence for structured output, cost and latency. The ones picked become `perf_fields`. That list controls what is displayed, so it is not a full inventory of recorded data: the runner records `model` and `usage` whatever was picked.